**Is there a way to stop Claude apps gateway from failing its readiness check while Cloud SQL fails over?**

Yes. Set `readiness_grace_seconds` in the `store` block of `gateway.yaml`, the block that configures the gateway's Postgres database. With it, the gateway keeps passing its readiness probe through a Cloud SQL failover. The Google Cloud worked example, which is not a supported production deployment, includes the line with a value of `300` but leaves it commented out, so you have to uncomment it to apply it. Uncommented, the Cloud Run version looks like this:

```yaml
store:
  postgres_url: ${GATEWAY_POSTGRES_URL}
  readiness_grace_seconds: 300
```

On GKE, that example sets `postgres_url` to `${file:/secrets/postgres-url}` instead.